**Launch checklist: a nightly report tool behind a Claude async tool loop (Python SDK)**

Async tools on the Claude Messages API let an application answer a slow call with a running result and deliver the final result later. Before a real long job, such as building a sales report, replaces the stand-in in Anthropic's tutorial loop, check each item.

- [ ] **The job has its own deadline.** Slow work needs a time limit so that every call ends.
- [ ] **Shutdown reaches all of the work.** The cleanup code that runs when the loop stops must still be able to stop the job, including any child processes that it started.
- [ ] **The idle limit exceeds the slowest job.** The tutorial sets `MAX_WAIT_SECONDS = 600` for one wait and `MAX_IDLE_SECONDS = 1800` for the time after Claude ends its turn. Both numbers are that program's choices. Make the second one longer than the slowest tool takes.
- [ ] **An outage has been considered.** With `anthropic.Anthropic(max_retries=10)`, the retries are usually spent in under a minute, or longer if the API says how long to wait. Once the last one fails, or when the SDK doesn't retry an error, the loop ends and cleanup stops the report. If the job must outlast that, catch overload and connection errors and resend the request while calls are running, with a delay between attempts and a limit on them.
- [ ] **Every output names its job.** Repeat what identifies the work, such as the report's name, in results and in errors alike.
- [ ] **Outside text is distrusted.** Real output can contain text that the developer doesn't control, so treat it as untrusted.
- [ ] **Risky tools got extra review.** For a tool that deploys or pays, follow Anthropic's guidance on handling async tool output safely.